# Decision guide: finding the right place in the Zoom plugin's Contact Center material

The partner-built Zoom plugin for Claude documents the Zoom Contact Center API in `contact-center.md`, part of its `rest-api` skill. The questions below point to the right spot.

**Is the need a path name or a pattern for combining calls?** For a path name or endpoint discovery, use the inventory file. For orchestration patterns, open `../examples/`, which the plugin says should not be taken as the canonical source of path names.

**Which tag covers the feature?** Operations are grouped under 25 tags: Address Books, Agent Statuses, Asset Library, Call Control, Campaigns, Dispositions, Engagements, Flows, Inboxes, Logs, Messaging, Notes, Operating Hours, Queues, Recordings, Regions, Reports V2 (CX Analytics), Reports (Legacy Reports), Roles, Routing Profiles, Skills, SMS, Teams, Users and Variables.

**Is it reporting?** Two tags apply. CX Analytics, the V2 tag, has 11 operations, and Legacy Reports has 7.

**Is it custom fields or units?** Neither has a tag of its own, and both belong to Address Books. Look under `/contact_center/address_books/custom_fields` or `/contact_center/address_books/units`, where each resource can be listed, created, fetched, updated and deleted. For the fields of a single contact, call GET `/contact_center/address_books/contacts/{contactId}/custom_fields`.

**Is it an asset or an asset category?** Both sit in Asset Library, a tag of 12 operations. Assets use `/contact_center/asset_library/assets` and categories use `/contact_center/asset_library/categories`. Each supports list, create, get, update through PATCH, and delete.